**Passing AWS keys to the Anthropic Go SDK**

*Do I wire my access key and secret into the constructor to call Claude on Bedrock with US routing?*

You don't have to. The `bedrock.WithLoadDefaultConfig` option uses the default AWS credential provider chain:

```go
import (
	"context"

	"github.com/anthropics/anthropic-sdk-go"
	"github.com/anthropics/anthropic-sdk-go/bedrock"
)
// ...
	client := anthropic.NewClient(
		bedrock.WithLoadDefaultConfig(context.Background()),
	)

	message, _ := client.Messages.New(context.Background(), anthropic.MessageNewParams{
		Model:     "us.anthropic.claude-opus-4-6-v1",
		MaxTokens: 256,
		Messages: []anthropic.MessageParam{
			anthropic.NewUserMessage(anthropic.NewTextBlock("Hello, world")),
		},
	})
```

The `us.` prefix in `Model` picks the US regional endpoint on Amazon Bedrock's `bedrock-runtime`, and the request must go to a region that it covers, such as `us-west-2`. For Claude Opus 4.6 and other models numbered 4.6 or lower, pin an SDK version that predates the `2026-10-21` API default, which they don't support on Bedrock and which can cause a 400 error.